Before approving a new tool for his team, Tomasz, an engineering lead at a logistics firm, likes to know what is doing the work underneath. His developers have asked to add C# support to Claude Code, and he wants to know which engine supplies the completions and diagnostics.

For the C# LSP plugin in the Claude plugin marketplace, that engine is csharp-ls, a language server based on Roslyn. The plugin is the integration with Claude Code, and csharp-ls is what powers its code intelligence for C# projects. This explains why setup has two parts: the team installs the plugin and also installs csharp-ls itself, using either `dotnet tool install --global csharp-ls` or `brew install csharp-ls`. Tomasz can record both names in his review: C# LSP as the plugin and the Roslyn-based csharp-ls as the server behind it.